**MCP Apps UI resources in Claude Code**

MCP Apps UI resources are entries that have a `ui://` URI or the `text/html;profile=mcp-app` media type. They are pages for a host application to render rather than content for Claude to read. Claude Code leaves them out of the `@` suggestions and out of the resource list tool's results, so a server offering only UI resources shows an empty resource list. Reading a UI resource by its URI still works.